**`fromEnv()` without an API key set**

`fromEnv()` in the Anthropic Java SDK is not limited to a key or token that you set yourself. It can also locate a credential that comes from a CLI sign-in or from Workload Identity Federation. In those cases you don't have to set `apiKey` or `authToken` through a builder method, system property or environment variable.

```java
AnthropicClient client = AnthropicOkHttpClient.fromEnv();
```

Some credential still has to exist. A client that ends up with none gets a 401 error from the Claude API.